Apple App Store subscriptions to Claude Pro, Max, or Ultra are an exception when upgrading in place to the Team plan. The upgrade works differently for them than for subscriptions bought directly from Anthropic or through Google Play. Anthropic's Help Center article "Get started with the Team plan" has more information for people who signed up through the App Store.